**Asked by a developer chasing latency:** One agent in my workflow run asked for my custom lookup tool and then sat there while the others carried on. My code only replies when the session stops. What should trigger the reply?

**Answer:** The `agent.custom_tool_use` event itself should trigger it. In Claude Managed Agents (beta), each agent in a workflow run works in its own session thread, and a thread can wait on your client while the session still shows `running`. The idle with `requires_action` comes only when no thread is working, so a client that waits for it leaves the call unanswered while other threads are busy.

Handle the event on arrival in your stream loop. Check its `evaluated_permission`, run the tool if the call is allowed, and send back a `user.custom_tool_result`.